Viewing a Claude project's summary metadata is different from viewing the full project, and the Claude Compliance API feed at `GET /v1/compliance/activities` can show which one happened. A value of `true` in `preview_only` indicates that just the summary metadata was viewed. The field may also be null or missing. It belongs to the `ClaudeProjectViewed` object, whose activity type is `claude_project_viewed`.

```json
{
  "type": "claude_project_viewed",
  "claude_project_id": "claude_proj_01HX...",
  "preview_only": true
}
```

The excerpt leaves out `actor` and the remaining fields.